A search of the Terraform Registry may turn up a provider whose name looks close to Anthropic's. Installing it would let its code execute with the user's credentials, so a near match has to be rejected. Exactly one provider for Claude Platform is official. It is in beta, its code lives on GitHub in `anthropics/terraform-provider-anthropic`, and its Registry address is `anthropics/anthropic`.